**Worked example: matching tasks to skills in the Base44 plugin**

Suppose a developer uses Claude Code with the Base44 plugin from the Claude plugin marketplace and has five tasks on a Base44 app. Each task points to a different skill, going by the plugin's own descriptions.

**Task 1: initialize a project and configure an entity.** This belongs to base44-cli, the skill for the base44 command-line interface. The listing says the CLI is used for everything related to base44 projects: initialization, actions such as resource creation, and configuration of entities, backend functions, realtime actors and AI agents.

**Task 2: link Claude Code to the Base44 sandbox.** The matching skill is base44-remote-dev, which is for remote development from one's own coding agent. Claude Code qualifies, as do claude.ai and any MCP (Model Context Protocol) client, and cloud agents connect over MCP.

**Task 3: work on the app without a local copy.** Here base44-sandbox applies. Development takes place in Base44's cloud sandbox with the developer's own agent, with no local checkout and no deploy or push commands.

**Task 4: have the project communicate with a realtime actor.** That is the subject of base44-sdk. The base44 SDK is the library for communicating with base44 services, and projects use it to reach remote resources such as entities, backend functions, realtime actors and AI agents.

**Task 5: find out why a scheduled job failed in production.** The developer turns to base44-troubleshooter, which draws on workflow run history and backend function logs. The same skill is meant for failed automations, app errors and debugging function calls.